**Can someone paste a curl one-off for deleting a credential from a Claude Tag Bundle? I don't want to write a whole script.**

This calls the Delete Bundle Credential endpoint, which is a beta method of the Claude API:

```bash
curl https://api.anthropic.com/v1/organizations/claude_tag/bundles/$BUNDLE_ID/credentials/$CREDENTIAL_ID \
    -X DELETE \
    -H 'anthropic-version: 2026-10-21' \
    -H 'anthropic-beta: experimental-claude-tag-2026-10-21' \
    -H "Authorization: Bearer $ANTHROPIC_API_KEY"
```

Set three shell variables first: `BUNDLE_ID` to the Bundle's identifier (it starts with `capp_`), `CREDENTIAL_ID` to the credential's identifier (it starts with `apc_`), and `ANTHROPIC_API_KEY` to your key. Running it deletes the credential along with the host access it gave, with no way to undo it. The secret is not revoked at the service.